Three jobs come up when working with US National Provider Identifiers (NPIs) in Claude: checking a number, fetching the record behind a number, and finding providers when no number is at hand. Each job has its own tool. Checking belongs to `npi_validate`, fetching by number to `npi_lookup`, and flexible discovery to `npi_search`. Together these are the core tools of the NPI Registry connector.